Code that expects words as soon as a text block opens in a Claude Messages API stream will find none, because the block begins as `{"type":"text","text":""}`. The text is delivered afterwards, in objects such as `{"type":"text_delta","text":"Hello"}`. The empty block belongs to `content_block_start`, each text object is the `delta` of a `content_block_delta` event, and `content_block_stop` ends the block. Every one of these three events includes a number like `"index":0`, in the field named `index`.

```
event: content_block_delta
data: {"type":"content_block_delta","index":0,"delta":{"type":"text_delta","text":"Hello"}}
```